**Explaining Anthropic SDK middleware to a junior developer tomorrow. What's the simplest accurate breakdown of one function?**

Describe it as three parts and a return. First comes code that runs on the way out, before the request is sent. Second is the call that forwards the request to the next handler, which is the following middleware or, for the last one, the step that sends with the HTTP client. Third is code that runs on the way back. The function finishes by returning the next handler's response or a replacement for it. In the Python SDK:

```python
def my_middleware(request, call_next):
    # 1. runs on the way out
    response = call_next(request)  # 2. forward to the next handler
    # 3. runs on the way back
    return response
```

Position relative to the forwarding call decides when a line runs.